A client process can die halfway through a custom tool call in a Claude Managed Agents (beta) session. The TypeScript reference loop survives this because it derives each call's state from the session's own events and from nothing an earlier stream delivered. On restart or reconnect it finds the unanswered call in the history and executes the tool a second time, so write tools that tolerate repeats. The mechanism is a wipe of the loop's `seen`, `calls`, `states` and `done` variables followed by a complete replay of `sessions.events.list`, where `sessions` is the client's `beta.sessions` resource:

```typescript
seen.clear(); calls.clear(); states.clear(); done = false;
for await (const event of sessions.events.list(session.id)) track(event);
```